Picture an InvokeModel request to Claude on Amazon Bedrock (`bedrock-runtime`) whose `system` message sits at index 4 of `messages` and sets `output_config.effort`, the field used for per-message effort (beta). If the request omits the `mid-conversation-output-config-2026-07-01` beta, it can fail with status 400, and an unsupported model can cause the same failure. The error would read `messages.4.output_config: Extra inputs are not permitted`. Its general form is `messages.N.output_config: Extra inputs are not permitted`, with `N` standing for the message index.